`usage.cache_read_input_tokens` tells a Claude Messages API caller whether the prompt cache hit, but it says nothing about what changed. Cache diagnostics supplies the other half through the response's `diagnostics` field, which reports whether the request differed from the previous one. Reading the two together shows where to look, on turns that sent a real `previous_message_id` only. In Python, with `response` as the returned message and `prev_id` as the value sent:

```python
if prev_id is not None:
    print(response.usage.cache_read_input_tokens, response.diagnostics)
```